**When an organization permits only its own Claude Code mods**

An organization can restrict Claude Code to the mods it supplies itself, and any other mod you install is then refused by Claude Code's built-in guard. The `claude plugin test` command doesn't report this restriction, so look for the guard's message in the debug log (`claude --debug`), or in the transcript if the session hot-reloads a plugin directory, as an interactive `--plugin-dir` session does. The text names the option behind the policy:

```
mods are limited to your organization's by policy (allowManagedModsOnly)
```